The authority component of a `skill://` URI, in RFC 3986 terms, is filled by the first segment of the skill's path. SEP-2640, the MCP Skills Extension created on 2026-04-23, gives that position no special semantics under its convention for serving Agent Skills as MCP resources. Clients MUST NOT attempt DNS or network resolution of the segment. In `skill://git-workflow/SKILL.md`, for instance, `git-workflow` sits in the authority position and is simply the start of the skill's path.